An engineer at a customer company tries to connect the company's Claude organization to a vendor's app so that the company pays for the app's usage, and the approval page offers no organization. One explanation is the engineer's role: they hold neither of the two required roles in any organization that is eligible to link. Linked billing, which is in beta on the Claude API, accepts approval only from someone with the Admin or Billing role in the organization that they link.